**Q: Someone told me Claude Tag once helped Valence satisfy an urgent client request without any new code being written. True?**

True. The Claude Tag guide for startups (November 13, 2026) recounts that a client of Valence, the company behind the AI coach Nadia, urgently asked for a customization. Claude Tag, which teams use by mentioning @Claude in Slack, checked the code. Working with an engineer, it confirmed that the customization could ship with no code change. A teammate then had a solution ready for the client in under an hour.